**If I close the matter I'm working in with the product-legal plugin, it stays set as my active matter until I pick another, right?**

No. The matter-workspace skill in Anthropic's claude-for-legal product-legal plugin resets it. For `/product-legal:matter-workspace close <slug>`, Claude is told to confirm that `matters/<slug>/` exists, append a "Closed" entry with today's date to `matters/<slug>/history.md`, and move `matters/<slug>/` to `matters/_archived/<slug>/`. If the matter being closed was the active one, the `Active matter:` line in the practice-level CLAUDE.md is then set to `none — practice-level context only`. That reset is conditional, so it applies only when the closed matter and the active matter are the same one.